**Q: What are the exact signatures for `Analytics.Usage` and `Analytics.Cost` in anthropic-sdk-go? I'm writing interfaces to mock them.**

Both are beta resources of the Anthropic Go SDK with a single `List` method:

```go
client.Beta.Organization.Analytics.Usage.List(ctx context.Context, params anthropic.BetaOrganizationAnalyticsUsageListParams) (*pagination.ReportPageCursor[anthropic.BetaAnalyticsUsageItem], error)

client.Beta.Organization.Analytics.Cost.List(ctx context.Context, params anthropic.BetaOrganizationAnalyticsCostListParams) (*pagination.ReportPageCursor[anthropic.BetaAnalyticsCostItem], error)
```

`Usage.List` calls GET /v1/organizations/analytics/usage and yields `anthropic.BetaAnalyticsUsageItem` entries. `Cost.List` calls GET /v1/organizations/analytics/cost and yields `anthropic.BetaAnalyticsCostItem` entries. Make sure your mocks return `*pagination.ReportPageCursor`, because these two methods don't use the `*pagination.PageCursor` type that activity resources such as `Skills` and `Plugins` return. Keep them apart from `UsageReport` and `CostReport` too, which are separate resources with their own paths.